After a week of experiments with remote browsers, a data engineer named Tomás wants to see which ones he has opened, shut those he no longer needs, and look at how much searching and page reading his work has used.

The TinyFish plugin for Claude manages its cloud browser sessions with three tools:

```
create_browser_session
list_browser_sessions
close_browser_session
```

For the cleanup, `list_browser_sessions` and `close_browser_session` are the relevant names. The plugin also offers four more tools:

```
get_search_usage
list_fetch_usage
get_wallet
guide_next_step
```

Two of them carry "usage" in their names, `get_search_usage` for search and `list_fetch_usage` for fetch, TinyFish's page-reading function. The TinyFish marketplace listing gives `get_wallet` and `guide_next_step` by name in the same tool list.